**Retry logic for a second opinion that breaks**

A freight-quoting agent asks another model for guidance on odd shipments. Its developer is writing code to restart the whole turn if that request errors out, plus a cancel control.

The restart code isn't needed. In Claude Managed Agents (beta), a failed or interrupted consultation with the advisor, the model that the primary thread consults mid-turn, never fails the agent's turn. The agent continues after a generic notice that the consultation failed.

Cancelling has two scopes. A session-level `user.interrupt` sent during a consultation terminates the advisor thread with no advice delivered. A `user.interrupt` carrying the advisor thread's `session_thread_id` abandons only that consultation. The narrower form suits a control that drops the guidance and nothing else. The advisor thread, named `anthropic.advisor`, appears in the session's thread list. Advisor models aren't available on Amazon Bedrock.